**I heard Outtake's Recon Agent only checks one suspicious item at a time and stops there. Is that right?**

No. Outtake's Recon Agent begins with a single threat indicator, but it does not end with it. According to the description of the claude.com webinar "Long Running Agents: How Outtake built a cyber investigator on Claude," the agent traces that one indicator to the full adversarial network behind it, and it does so in minutes. The Recon Agent is a cyber investigator built on Claude. Its maker, Outtake, built a fleet of cyber agents that identify and dismantle threat networks across fake executive profiles, cloned websites and fraudulent apps.